**Since async tools get switched on at session creation, do their data handling terms cover only the sessions endpoint?**

They reach further than that. For async tools in Claude Managed Agents, the beta feature that lets an agent keep working during its tool calls, three endpoints are named as applicable:

- `/v1/agents`
- `/v1/sessions`
- `/v1/environments`

The status for these endpoints has two parts. The feature is not eligible for HIPAA, a restriction shared by all Managed Agents sub-features. It's also not eligible for zero data retention (ZDR), with an exception for self-hosted Managed Agents under Legacy ZDR. You do set `async_tools` when you create a session, but the agents and environments endpoints are listed alongside sessions under the same terms.